MakeBox CRM and a user's own GoHighLevel are the two systems that can sit behind salon work done from a Claude chat through MakeBox. One of them has to be connected via MakeBox, because the plugin handling the salon tasks does not serve as a CRM on its own. That plugin is Beauty Salon CRM by MakeBox, whose Claude marketplace listing states plainly: "The plugin is not a CRM by itself."